# What `/matter-intake` does and what it leaves to others

The `/matter-intake` skill in the litigation-legal plugin (Anthropic's claude-for-legal GitHub repository) collects information about a new legal matter. It lists three things that it does not do.

| Topic | What the skill does | What it does not do |
|---|---|---|
| Conflicts check | It records the result, status, method and entities checked. | It does not run the check. |
| Initial theory of the matter | It captures what the user says. | It does not decide or invent a theory. |
| Legal hold | It flags the hold if one is missing. | It does not issue the hold; the user does. |

Actual conflicts clearance takes place in whatever system, or by whatever judgment, the house practice profile declares. When a user reports the matter as "cleared," the skill takes the statement at face value and captures the metadata.

That metadata goes into the `conflicts` block of the matter's row in `_log.yaml`, the plugin's log of matters. The sample row shows its shape:

```yaml
  conflicts:
    status: cleared
    method: corporate-legal
    cleared_by: "K. Patel"
    cleared_date: 2026-04-20
    override:                   # populated only on Path 3 bypass
      by: null
      date: null
      rationale: null
```

Four fields describe the clearance: `status`, `method`, `cleared_by` and `cleared_date`. The nested `override` holds `by`, `date` and `rationale`, and these are filled only in the case that the skill calls a Path 3 bypass. In the sample they are all `null`. A `cleared` entry in this block therefore documents a clearance performed elsewhere and reported by the user.